Field technicians for an elevator company question Claude about a thick service manual that is cached at the start of each conversation. The developer is sketching a loop that resends any declined question to another model, and he expects to pay for writing that conversation to the cache again.

Client-side fallback, beta middleware in the Claude SDKs, replaces the loop. After a refusal it sends the original request to the next model on the developer's list, then to the one after, and stops when a model answers or no models remain. If all of them decline, the last refusal comes back, not an error.

The middleware also redeems fallback credit on the developer's behalf, which keeps a cached conversation from being billed as a second cache write. The retry isn't free, though: each one is a separate request at the fallback model's prices.